SEP-994 (created 2025-07-17) requires that all Model Context Protocol (MCP) decisions be documented publicly, and it maps each kind of decision to a location. Technical decisions go in GitHub Issues and SEPs, and governance decisions use those same two places. Specification changes are recorded in the changelog on the MCP website. Process changes are recorded in the community documentation.